# Questions and answers on reading a tres-tx-story result

These answers describe what a user sees from `tres-tx-story`, the transaction-analysis skill in the TRES Finance plugin for Claude Code.

**What do the arrow colors mean?**
Each arrow and its label share a color determined by type. Red (`#dc2626`) marks an outflow from wallet to contract, green (`#16a34a`) marks an inflow from contract to wallet, and orange (`#ea580c`) marks gas.

**How are the shapes told apart?**
The sending internal wallet has fill `#EAF3DE` and stroke `#639922`. The receiving internal wallet has fill `#dcfce7` and stroke `#16a34a`, the same green as inflow arrows. The smart contract has fill `#EEEDFE` and stroke `#7F77DD`.

**What is in the footer?**
The footer is a route card. It carries the function name in a yellow badge (background `#FEF9C3`, text `#854d0e`), the words "via ContractName", tags for the protocols and a button labelled "Explain X ↗". Pressing the button makes this call:

```
sendPrompt('How does [ContractName/protocol] work?')
```

**Does the written explanation require accounting knowledge?**
It is not meant to. The skill aims the text at a person familiar with crypto but not with accounting. It instructs Claude to leave out jargon such as "FIFO", "sub-transaction" and "balanceFactor" and to say "received", "sent", "swapped X for Y" or "paid as gas".

**What happens if TRES has no record of the hash?**
Claude is instructed to say that the hash wasn't found in TRES and to ask if the user would like to check it or supply another.

**What if the session cannot be authenticated?**
The skill's instruction for an auth failure is to tell the user to check the TRES connection and re-authenticate.